Making polished content by talking with Claude, and then steering, editing, sharing or exporting it, is the purpose that Anthropic gives for one group of five tools. Those tools are Claude Docs, Claude Slides, Claude Design, Claude Dashboards and Claude Motion, and together they come under the name Claude Artifacts. Anthropic says the steering and editing can happen at any time.